**My message builder keeps only user and assistant turns when it reloads a chat. Anything wrong with that?**

There is if the chat ever included other messages. Preserved thinking on the Claude API checks that the conversation before a replayed `thinking` block matches what was there when the block was produced. A `role: "system"` message sent mid-conversation belongs to that history, and so does a turn-scoped message that has since been cleared.

Neither kind breaks the prefix check when it stays at its original position and is replayed verbatim. Change the builder to store and reload the whole `messages` array in order, system entries and cleared messages included, without rewording them. When you need a new instruction, append another message and leave the old ones alone.